The question of which system to trust, asked under the Ask-Once, Then Route Convention in the estate-and-tax-brief skill of Anthropic's Claude for Financial Advisors plugin, is not a one-time check at the start. A source that the advisor mentions while data is still being gathered counts too. A CRM note or an outside document raised that way gets the same question from Claude before it is merged in with the other data.